# How to Build the Chart Set for an Earnings Update

Step 12 of the workflow in the earnings-analysis skill (earnings-reviewer plugin, Anthropic's financial-services repository) asks for 8-12 charts centered on quarterly trends and what's new. Eight charts are required and four more are optional.

**1. Draw the four trend charts, each spanning the last 8-12 quarters.**

- Quarterly revenue progression is a bar chart that marks the beat or miss versus estimates each quarter and highlights the current quarter.
- Quarterly EPS (earnings per share) progression is a bar chart showing adjusted and GAAP figures along with the beat or miss.
- Quarterly margin trend is a line chart of gross margin, EBIT margin and net margin.
- Key operating metrics is a multi-line chart of whatever is relevant to the company, such as customer count, ARPU (average revenue per user) or units sold.

**2. Add the other four required charts.**

- Revenue by segment/geography can be a stacked bar or a table, comparing the current quarter year over year (YoY) with growth rates by segment.
- The beat/miss summary can be a waterfall or a table, showing what drove the variance from estimates.
- The estimate revision chart uses bars to compare old and new fiscal-year estimates.
- The valuation chart plots P/E or EV/EBITDA with its historical range, current multiple and fair value multiple.

**3. Use leftover space for optional charts.** The choices are a peer comparison (if peers have reported), guidance versus Street estimates, cash flow metrics, and balance sheet highlights if they are notable.

**4. Check the style.** The skill's guidelines say to focus on trends, meaning quarterly progression, and to highlight changes, meaning beats, misses and estimate revisions. Each chart should be simple and clear because this report is produced on a fast turnaround.